**Finding a starting point for a common project**

A regional credit union has hired its first AI engineer, Tomas, and asked him which internal projects already have a known recipe. His list mixes sorting member emails, a chat helper, screening forum posts, condensing contracts and a product-shopping assistant.

Anthropic's Claude Platform documentation has in-depth production guides that line up with each item. The five use cases covered are ticket routing, customer support agents, content moderation, legal summarization and commerce agents. Tomas can pair member email sorting with ticket routing, the chat helper with the customer support agent guide, forum screening with content moderation, contracts with legal summarization, and the shopping assistant with commerce agents.

All five are linked from one overview page, "Guides to common use cases", at https://platform.claude.com/docs/en/about-claude/use-case-guides/overview.